A platform engineer plans to drop a few small folders of Claude instructions into the company's giant all-in-one code repository, reasoning that the files themselves are tiny.

That plan can fail with Claude Tag. When a GitHub repository is registered as a plugin marketplace (a repository listing plugins, each of which bundles skills), the whole repository downloads as one archive by default. This happens when the admin clicks **Create** and again on every sync after that. The archive can't be larger than 512 MiB. The limit applies to the entire repository archive, so a large monorepo over that size is rejected even when the plugins inside it are small. A smaller repository dedicated to the plugins avoids the problem.